A roofing team that keeps its jobs in the Trussi CRM (customer relationship management system) may want to look up customers and projects, follow the pipeline and schedules, get reports and dashboards, and record updates by asking in everyday words from inside a Claude chat. The Claude marketplace plugin offered for this purpose is called Trussi AI, and it links the Trussi roofing CRM to Claude.